**Q: I work at a small accounting firm and saw something called NumbersGame Ramp in the Claude marketplace. What does it actually do?**

NumbersGame Ramp, also written "Numbers Game – Ramp," is a plugin listed on the Claude marketplace for accounting firms. It lets the firm read each client's Ramp business inside Claude, next to that same client's books in QuickBooks Online or Xero. The listing's tagline is "Read your clients' Ramp spend next to their books." In practice, you ask Claude questions about a client's Ramp bills, card transactions, reimbursements and vendors, including which bills have not yet reached QuickBooks or Xero. The plugin only reads from Ramp and does not change anything there.